**Can I move my cache breakpoints each turn without ruining Claude's earlier reasoning?**

Yes. You're asking about `cache_control` markers, and they don't count as a change for the prefix check. The prefix check is the test that models with preserved thinking, such as Claude Fable 5.2 and Claude Opus 5.6, run on the Claude API to confirm that `system`, `tools`, and the messages before a returned thinking block haven't changed since Claude wrote it. A `cache_control` marker tells the API where to cache. It isn't content that Claude reads, so the check ignores it. Keep the actual text of the system prompt, tools, and earlier messages intact while you reposition the markers.